**Q: Is the unsolicited-task design in MCP built on top of multi round-trip requests? They look like one package to me.**

They are separate. According to SEP-2663, the MCP Tasks Extension proposal created 2026-04-27, allowing unsolicited tasks (task handles that a server chooses to return per request) happens to align with SEP-2322, Multi Round-Trip Requests, but the two proposals are not coupled.

Their input mechanisms are distinct as well. A server needing client input before it returns a `CreateTaskResult` uses the multi round-trip flow on the original request. During task execution, `inputRequests` surface through `tasks/get` and are fulfilled through `tasks/update`.

SEP-2663 is a Final historical record, and the current MCP specification is authoritative.